Long answers about overwintering hives sometimes stop early when a beekeeping advisor built on Claude is tested. The developer's script stamps every attempt with "ok" or "bad" and gives the bad ones a zero.

In the hillclimb state schema v2, which defines the `state.json` an adapter passes to the `report.html` renderer, each attempt is a `RepResult`, and unfinished ones are marked differently. A rep that did not finish `'ok'` gets a `status` string such as `'truncated'`, with `scores` left as `{}`. A rep that finished normally has no `status` field at all, so the "ok" stamp should be dropped.

```json
[
  { "scores": { "helpful": 9 } },
  { "status": "truncated", "scores": {} }
]
```

Truncated rows are counted in the variant's `errors` field, which appears as a "WARNING N not scored" badge and never enters the means.